**Does Claude only have pre-built connectors?**

*Question:* I assumed Claude connectors meant one fixed, ready-made set and nothing else. Is that right?

*Answer:* That's only part of it. Connectors, the feature that joins Claude to the tools and data sources a team already uses, come up in the Claude Help Center in two kinds: pre-built connectors and custom connectors. Each kind has its own group of articles inside the Connectors collection, one titled Pre-Built Connectors and the other titled Custom Connectors. A third group, titled General, holds the general guidance on connectors. Since your question is about going beyond the ready-made ones, Custom Connectors is the group to open, and General is where to look for broader questions about the feature.